**One managed MCP configuration for Windows, macOS and Linux in Claude Desktop**

When an organization's computers run different operating systems, the same MCP server may need a different command, arguments, environment or helper on each. Third-party Claude Desktop deployments have handled this in a single configuration since v4.29.0 (2026-10-27), which introduced `platformOverrides`. Local, remote and web search entries in `managedMcpServers` accept it. Check every platform's values before rollout, since an invalid value under Linux, for example, removes the server from Windows and macOS devices as well.